Anthropic's changelog entry on unifying Claude Cowork and chat includes a notice commitment for Enterprise organizations. The company said that Enterprise admins will hear from it at least 30 days before anything changes for their organization. The unification makes everything Cowork does available from any conversation, and Anthropic said it would start on Pro, Max, and Ultra plans, with Team and Free plans following.